Common Room's Claude connector takes action on contacts in addition to looking them up. According to its Claude marketplace listing, it can enroll contacts in sequences or campaigns, add them to call lists, or export them to the user's CRM (customer relationship management system). Once one of these actions has been taken, the connector lets the user check the result for every contact.